A logistics company runs two jobs on Claude Haiku 5.5 (`claude-haiku-5-5`). One tags delivery notes as damaged, late or fine. The other untangles conflicting shipment records. The developer wants little deliberation on the first and more on the second, and has been writing "don't overthink this" into prompts.

The control meant for this is the `effort` parameter. Claude Haiku 5.5 uses adaptive thinking, on by default, in which the model decides when and how much to think, and `effort` steers the depth of that thinking. Its default for this model on the Claude API is `medium`.

She can set `effort` separately for each job, choosing lighter thinking for tagging and deeper thinking for reconciliation. Thinking effort is one of the factors behind actual latency, along with prompt length and output length, so she should time both jobs after the change.